Snapshot tests for a marina's berth-booking assistant send deliberately bad requests and compare the failure wording, character by character, with text saved earlier from OpenAI. Against `claude-sonnet-5-6`, called with the OpenAI Python SDK, the errors parse without trouble but the comparisons fail.

Both results are expected under OpenAI SDK compatibility, the layer that lets an OpenAI SDK test the Claude API. It keeps error formats consistent with the OpenAI API, while the detailed messages inside are not equivalent. Message text should be used only for logging and debugging.

The developer should delete the wording comparisons and write the message to the test log, where it still helps to diagnose a failure. The tests can assert on documented outcomes instead. For example, sending `n` with any value other than 1 returns a 400 error, and so does a `response_format` of `json_object`.